An olympiad coach who tried a research-level problem sees a last burst of parallel workers start after the draft was already written and revised. He is curious where those final tasks came from.

They come from the select step in the FULL proof tail of the math-proof plugin's siege skill. The skill launches one `math-proof-judge` with the SELECT BRIEF. That judge writes up to MAX_COMMIT query files named `DIR/r3_q{k}.md` and exactly one `DIR/r3_verify.md`, where DIR is the run directory and MAX_COMMIT caps the number of queries. The next step, the commit wave, runs every r3_q file plus `r3_verify.md` together as one wave. This gives the run a last wave of full proof attempts alongside a check of the draft before finalizing. Unlike the waves in the round loop, whose answers the next plan judge screens, the commit wave has no screen step.